**Giving a Claude Code project access to an MCP server**

Work in a Claude Code project sometimes needs an MCP server, and a cloud thread (a cloud-hosted worker session) doesn't load a repository's `.mcp.json` servers. What it does start with is the set of claude.ai connectors on your account, limited to those its cloud environment's network access permits. So confirm that the server appears as connected on your connectors page at claude.ai/customize/connectors, and that the environment's network access lets it through. Projects are currently in public beta.